**Q: Is there a way to make Claude Code treat the model IDs in my allowlist literally, so new point releases don't slip in?**

Set `availableModelsMatch` to `"exact"` in managed settings. Each model ID in `availableModels` then permits only the version it names, instead of also permitting later releases that extend it:

```json
{
  "availableModels": ["claude-opus-5"],
  "availableModelsMatch": "exact"
}
```

With this pair, `claude-opus-5` no longer lets in Opus 5.5. The key needs Claude Code v2.1.283 or later. Its reach over the Default option has a condition: an `"exact"` list affects Default only when the managed `availableModels` list names at least one model or family.